**Checklist for Azure Kubernetes Service, please. Self-hosted Claude Managed Agents, sandbox side.**

Start with the cluster-wide pieces: the upstream Agent Sandbox controller with its extensions, and a network plugin that enforces NetworkPolicy. Next, create a node pool with Pod Sandboxing. Its nodes carry the label `cma.anthropic.com/sandbox-node=true` and the taint `cma.anthropic.com/sandbox-node=true:NoSchedule`.

In `cma-values.yaml`, set `platform` to `aks` and give `aks.networkPolicy` the name of the cluster's network policy engine, which is `cilium`, `calico`, or `azure`:

```yaml
platform: aks
aks:
  networkPolicy: cilium
```

Only `cilium` supports the `closed` and `gateway` egress modes, which also need LocalDNS turned off and extra setup. Finally, test the chart on your cluster before agents do real work there.